**A plugin scan check that silently stops matching in PHP**

A PHP comparison against the string `credential-exposure` can quit matching without raising any error once an application moves to version 1.21.0 of the Anthropic PHP SDK, released on 2026-12-14. In that release the hyphenated kebab-case values were replaced by underscored snake_case ones, so the value to compare became this:

```text
credential_exposure
```

The affected field is the plugins field `content_scan.reason`, which the release also turned into an enum.